**Q: A colleague insists that asking Claude Fable 5.1 to hunt for security holes in our own code is off-limits, so we should disguise the prompt. True?**

Your colleague is mistaken. Finding vulnerabilities in source code is permitted on Claude Fable 5.1, so you can ask for it openly.

The belief may date from the previous model. The safety classifiers on Claude Fable 5.1 produce fewer false positives (harmless requests wrongly blocked) than those on Claude Fable 5 did at launch. Fewer is not zero, though. A harmless request can still be blocked, and when that happens the Claude API response carries `stop_reason: "refusal"`. Have your application check for that value.